Client classes and model-ID formats depend on the provider through which Claude is called: the first-party Anthropic API, Claude Platform on AWS, Amazon Bedrock, Vertex AI or Foundry. For an eval, all code written for the runner has to use the client class and model-ID format belonging to the provider of the app under test. Judge calls, in which a model grades the app's outputs, fall under the same requirement.